Don't expect each Claude request to produce its own `Encrypt` or `Decrypt` entry in CloudTrail. On Claude Platform on AWS with Enterprise Frontier Safeguards (in beta), those entries begin after your customer-managed key has taken effect, and they don't map one-to-one to requests. What you verify is the caller. For any entry your own team didn't cause, the `userIdentity.invokedBy` field should name the service principal permitted in the key policy: `aws-external-anthropic.amazonaws.com`.